`claude-opus-4-5` and `claude-sonnet-4-5` are the model IDs without a date for Claude Opus 4.5 and Claude Sonnet 4.5. Each is included in its model's retirement. On the Claude API, `claude-opus-4-5` retires together with `claude-opus-4-5-20251101` on January 22, 2027, and `claude-sonnet-4-5` retired together with `claude-sonnet-4-5-20250929` on November 30, 2026. The undated form names the same model, so it offers no way around the retirement.